Withdrawing a policy attestation on a beta user profile means setting its value in `policy_attestations` to null instead of an object. From the 2026-12-07 release of Anthropic's `ant` command-line tool, 2.17.0, both writing and reading that field needed an explicit beta value, which only the eligibility list methods add without being asked. The earlier values `user-profiles-2026-08-18` and `user-profiles-2026-09-04` bring back an older format that the new types don't cover. The value to pass is `platform-efs-attestation-2026-11-05`.